**Giving a whole team the same Claude Code configuration**

When everyone on a project should have the same permissions, hooks, plugins and required environment variables in Claude Code, the place for them is the shared project settings file, `.claude/settings.json` in the project folder. Saving `acme-app/.claude/settings.json` covers your own copy of `acme-app/` only. Commit it to the repository, and it can then arrive in a teammate's clone and in a cloud session on that project. Some committed settings wait until each teammate trusts the folder, and a few keys never take effect from a repository file.